Some work suits a handoff to Claude as a task that runs on a schedule, and other work is better kept in a chat. To sort one kind from the other, Anthropic promises a set of four quick questions. They come under the heading "What's worth scheduling" in the learning outline of the "Scheduled tasks" webinar that Anthropic arranged with its partner Andela for Dec 22, 2026.